**Q: Honestly, I never tagged a single vendor as 1099-eligible in QuickBooks. So the tax-season-organizer skill is just going to tell me I have no contractors, isn't it?**

No, the skill anticipates this. Its Connector Query Guide, in Anthropic's small-business plugin, lists it as a common issue that many QuickBooks users do not tag vendors as 1099-eligible. If the `1099 eligible` filter returns few or no results, Claude is told to pull all vendors with significant payment totals and let you or your accountant classify them. The skill also has Claude note this in the output. Separately, the year-end filter picks up vendors by category, such as consulting, contract labor or freelance, even when they are untagged.